# Names to get exactly right when automating an EFS rollout

Automation for a company that offers Enterprise Frontier Safeguards (EFS) on Claude Platform touches a handful of identifiers. They fall into two jobs: turning EFS on, and steering Messages API requests into the workspace that has it.

## Job one: turning EFS on with the Admin API

For an existing workspace, a single request attaches the bucket and turns off Anthropic Human Review. Two storage fields in that request must carry the same bucket.

| Language | First field | Second field |
| --- | --- | --- |
| Base spelling | `safeguards_storage` | `transcripts_storage` |
| Java, PHP | `safeguardsStorage` | `transcriptsStorage` |
| C#, Go | `SafeguardsStorage` | `TranscriptsStorage` |

## Job two: choosing the workspace for requests

Mistakes here can be quiet, because a Messages API request through the wrong workspace can succeed without EFS.

**`workspace_id`** belongs in the federation token exchange. Set it when a Workload Identity Federation rule covers more than one workspace.

**`anthropic-workspace-id`** is a header. It picks the workspace for a credential that spans more than one.

**No identifier at all** is needed for a Developer API key limited to one workspace, since the key's scope determines the workspace.

**`ant profile activate`** and **`ant auth status`** serve CLI sign-in. After signing in under a CLI profile for the EFS workspace, run:

```bash
ant profile activate <profile>
ant auth status
```

Activation selects the profile, and the status command confirms the result.

## An easy mix-up

`workspace_id` and `anthropic-workspace-id` both name a workspace but go in different places. The underscore form is set during the token exchange, while the hyphenated form is sent as a request header.